**Endpoint, sort order and paging for listing customer-owned S3 buckets?**

*Enterprise Frontier Safeguards, Admin API. I want every bucket in the org in as few calls as possible.*

Call `GET /v1/organizations/external_storage`. It lists your organization's customer-owned Amazon S3 buckets for Enterprise Frontier Safeguards (EFS, in beta), with the newest first. A page holds 20 results by default, and `?limit=` raises that to as many as 1,000:

```
GET /v1/organizations/external_storage?limit=1000
```

To continue past one page, take `next_page` from the response and send it as `?page=` on the following request:

```
GET /v1/organizations/external_storage?page=<next_page value>
```